**Q: I've been using Managed Agents Memory from Java since the spring, and now I see a header named `agent-memory-2026-07-22`. Judging by the name, I need an SDK from July 22 or later, right?**

No, the date in the header's name is not the date of the SDK release. The Anthropic Java SDK added the `agent-memory-2026-07-22` beta header in version 2.48.0, released on 2026-07-02. Memory itself arrived earlier: version 2.27.0 (2026-04-23) added the Claude Managed Agents Memory public beta. So 2.27.0 is where the Java SDK first supported Memory as a public beta, and 2.48.0 is the first version that includes that beta header.